Messages from a game studio's internal chat now land in Claude Code, and the tools programmer who built the bridge wants Claude to know what they are and how to route an answer. His bridge is a channel, an MCP server that pushes events into a session as `<channel>` tags (research preview). The place for this guidance is the `instructions` string in the MCP `Server` constructor. It is recommended rather than required, and Claude Code delivers it to Claude as context when the server connects.

The string should cover what events to expect, what the tag attributes mean, and whether to reply. If replies are wanted, it names the tool to use and the attribute to pass back, such as `chat_id`. In TypeScript:

```ts
instructions: 'Messages arrive as <channel source="your-channel" chat_id="...">. Reply with the reply tool and pass chat_id back.',
```